**Q: My wrapper script exports `ANTHROPIC_BASE_URL` to change the Claude API host. I'm about to add `--profile work` to each `ant` call in it. Anything I'd break?**

A: Yes, the host override. Normally either `ANTHROPIC_BASE_URL` or `--base-url` points the `ant` CLI at a different API host. In the latest version of `ant`, though, a request made with `--profile` and no piped key or token ignores `ANTHROPIC_BASE_URL`. The host is then chosen like this:

1. `--base-url`, if you pass it.
2. Otherwise, the `base_url` saved in the profile.
3. If the profile has none, `https://api.anthropic.com`.

So if your `work` profile has no `base_url`, requests will go to `https://api.anthropic.com`. To keep your host, add `--base-url` to the calls or store it in the profile with `ant profile set`, where `base_url` is a writable key.